**Do we have to build a second worker fleet for our own Managed Agents server?**
*Budget question, really. We run self-hosted sandboxes today against hosted Claude Managed Agents, and my manager is pricing out duplicate machines for the self-hosted server.*

A new fleet isn't required. Workers that already run self-hosted sandboxes with the hosted service can serve a self-hosted Claude Managed Agents server as well. They need reconfiguring first, so that they point at your server. Plan that change as an explicit step in the move, and confirm that a worker is polling each environment on your server afterward, because a session with no worker starts normally and then stalls with no error at the first call that needs one.